Discord rejects any message over 2000 characters, so a bot relaying long Claude Code responses sends them in pieces. The Discord plugin in anthropics/claude-plugins-official makes three aspects of this configurable in `access.json`. The size at which splitting happens is `textChunkLimit`. Where the break falls, at the limit (`length`) or preferably between paragraphs (`newline`), is `chunkMode`. How the pieces are threaded under the inbound message, whether only the first (`first`), every one (`all`) or none (`off`), is `replyToMode`.

```jsonc
"textChunkLimit": 2000,
"chunkMode": "newline",
"replyToMode": "first"
```